**Editing a slide deck that a different session created**

A user of Claude Desktop on third-party (3P) who wants Claude to revise a slide deck, design, or live artifact from another session on the device can ask from a task. Asking from a chat works too, provided the app is at version 20.3155.0 or later; before that release, only the chat's own artifacts are reachable from a chat. Most edits made from a chat go through with no confirmation, while some cases, for example a live artifact able to use connectors, make Claude ask first. This reach is part of access between chats and tasks.